If a Claude Managed Agents (beta) agent still starts workflow runs in new sessions after an update meant to stop them, check whether that update sent this:

```json
{"workflows": null}
```

In a `multiagent_20261001` block, `null` means "return to the default", and the default for dynamic workflows is enabled, so the feature ends up on. Stopping it takes an explicit type in `agents.update()`, after which it remains off until some update enables it again:

```json
{"workflows": {"type": "disabled"}}
```